A page that a Claude Managed Agents agent retrieves with its built-in web tool is not fetched by your container, even under `config.type: "self_hosted"`, where other tools run on infrastructure you control. Anthropic's servers perform searches and fetches in both environment types. A developer who wants to narrow or remove that access does so in the agent toolset, by disabling `web_search` and `web_fetch` or by limiting them through `allowed_domains` or `blocked_domains`.